`mcp_servers` lists the remote MCP servers used as connectors in third-party platform (3P) deployments of the Claude for M365 add-in, where inference goes to an LLM gateway, Amazon Bedrock, Vertex AI, or Microsoft Foundry. An organization using connectors must allowlist those server URLs. The add-in's task pane calls the servers directly from the user's machine, so each one must allow CORS for `https://pivot.claude.ai`. If a server uses OAuth sign-in, the same applies to its authorization server.